**Recognizing when to replace a plugin server**

Replacing a plugin's remote MCP server with an administrator-defined one, through an entry in `managedMcpServers`, is a remedy for some problems that users report in Claude Desktop on 3P (third-party). The wording of the user's message shows when this remedy is available. Look for a request to "set it up as a managed connector" or to "add the connector for your organization". Either wording points to the replacement.